**An overview of AI Fluency for Scientists (beta)**

AI Fluency for Scientists (beta) is a course on Claude Academy that teaches a structured, AI-fluent way of approaching scientific work. It runs to 40 lessons, takes about 3 hours in total, and does not award a completion badge. Its audience is working scientists in the life sciences, including bench, computational and clinical researchers, and it assumes no prior experience with AI. Individual lessons last between 2 and 7 minutes, and most of them are hands-on exercises carried out in Claude.

The course sets out three skills. A learner who finishes it can get help analyzing sensitive data without handing that data over. The learner can also ask for answers that can be checked, meaning answers in which the code, the assumptions and the sources are shown. The third skill is handing off an entire workflow and then testing whether the result deserves trust.

Alongside those skills, the course has learners build three things. The first is a workspace in which Claude already knows the learner's research, so the learner no longer has to explain it. The second is an agent that finds new papers in the learner's field and reports on them every week. The third is a benchmark of five tasks that shows whether a newly released model is better at the learner's own work.